**Events lost during a brief receiver outage**

A receiver that goes offline for a short while can come back having missed events that Anthropic will not resend. The reason is that Anthropic makes just a few further attempts, spread across the minutes following the first failure, and discards the event once the last one fails. This limited retry behavior applies to organization webhooks on the Claude API (beta). Anthropic gives no notice of the drop, so check the underlying resources, such as keys or buckets, after an outage.